Priya is handing her laptop back at the end of an internship. She used Claude Code in a dozen repositories and started writing a shell loop to clear each one in turn.

The loop is unnecessary. Claude Code's `claude purge` command accepts `--all` in place of a path and purges state for every project at once:

```bash
claude purge --all
```

One behavior differs from a single-project purge. `history.jsonl`, the file under `~/.claude/` that records the prompts she has typed, is normally filtered so that only the chosen project's lines are removed. With `--all`, the file is deleted outright. That takes away up-arrow prompt recall, `Ctrl+R` history search, and `!` shell-command completion. The `shell-snapshots/` and `backups/` directories remain, because they are not project-scoped.